**Filling the Claude Code model picker from an LLM gateway**

When Claude Code runs through an LLM gateway, the gateway's `/v1/models` endpoint can provide the entries for the `/model` picker. Adding one entry by hand with `ANTHROPIC_CUSTOM_MODEL_OPTION` then becomes a fallback, for a model missing from the discovered results or for a setup in which discovery is off. This feature is called gateway model discovery, and the environment variable that enables it is `CLAUDE_CODE_ENABLE_GATEWAY_MODEL_DISCOVERY=1`.